A university IT technician maintains a service that captures lectures from Zoom. She notices that the feed drops whenever her code tries to join a lecture it has already joined.

The zoom-rtms skill, which ships in the partner-built Zoom Plugin in the anthropics/knowledge-work-plugins repository, explains the behavior. Zoom Realtime Media Streams (RTMS), the service that delivers live meeting media to a backend, allows only one connection per stream. A new connection kicks out the existing one, so a second join attempt removes the connection that was working.

The skill's advice is to track active sessions to prevent duplicate join attempts. For the technician, that means keeping a record of streams already joined and skipping any repeat. The skill also says delayed webhook responses cause duplicates, so her handler should respond with 200 immediately. Both issues appear in `troubleshooting/common-issues.md`.